**The `in_tool` flag in a streaming UI**

`in_tool` (`inTool` in TypeScript) is a boolean your own code keeps so that a Claude Agent SDK streaming UI can mix text with tool status. A `tool_use` `content_block_start` prints a status such as `[Using Read...]` and sets it. `text_delta` text is written only while it's false. `content_block_stop` prints "done" and clears it if it was set. In Python, with partial messages enabled, `sys` imported and `in_tool = False` before the `query()` loop, handle each `StreamEvent` like this:

```python
event = message.event
event_type = event.get("type")

if event_type == "content_block_start":
    content_block = event.get("content_block", {})
    if content_block.get("type") == "tool_use":
        tool_name = content_block.get("name")
        print(f"\n[Using {tool_name}...]", end="", flush=True)
        in_tool = True
elif event_type == "content_block_delta":
    delta = event.get("delta", {})
    if delta.get("type") == "text_delta" and not in_tool:
        sys.stdout.write(delta.get("text", ""))
        sys.stdout.flush()
elif event_type == "content_block_stop":
    if in_tool:
        print(" done", flush=True)
        in_tool = False
```